**Header values in the Amazon Bedrock memory store example**

`anthropic-version: 2026-10-21` and `anthropic-beta: managed-agents-2026-04-01` are the header values sent in Anthropic's example request for retrieving a Managed Agents memory store on Amazon Bedrock. A memory store is a named container for agent memories, and it is fetched with the beta endpoint `GET /anthropic/v1/memory_stores/{memory_store_id}`. Both headers are listed as optional for this endpoint.

```bash
-H 'anthropic-version: 2026-10-21' \
-H 'anthropic-beta: managed-agents-2026-04-01'
```